Agents built on the Claude API, where Claude is given a goal and tools and chooses its own steps, suit applications that must handle varied, unpredictable tasks. You can create an agent once, make sure it works reasonably well, and then deploy it against a wide range of problems. That flexibility has a price: agents involve trade-offs in reliability and cost, and completing tasks reliably and economically is often harder with an agent.